A product lead at an events company has a wish list for a Windows video app: captions during talks, a way for guests to check their camera before entering, and numbers on connection quality. He wants to know which items have example code. The Zoom plugin's Video SDK Windows samples reference groups five Zoom Video SDK samples under "Advanced Features", and three of them answer his list directly. `VSDK_TranscriptionAndTranslation` shows live captions, `VSDK_PreviewCameraAndMicrophone` shows device preview before join, and `VSDK_ServiceQuality` shows network quality statistics. The remaining two cover needs that he has not raised yet: `VSDK_MultiStreamVideo` handles multiple video streams, and `VSDK_ShareScreenPreprocessorDemo` demonstrates custom share processing. He assigns one engineer to each of the three matching samples.